"Visual Assessment" is the plotting check of integration quality in the scvi-tools integration reference of Anthropic's bio-research plugin. It places three panels side by side and colors each by batch. The first is PCA before integration. The second and third are UMAPs built from neighbors on `X_scVI` and `X_scANVI`, the latent representations from the scVI and scANVI models.

```python
fig, axes = plt.subplots(1, 3, figsize=(15, 4))

sc.pp.pca(adata)
sc.pl.pca(adata, color="batch", ax=axes[0], title="Before (PCA)", show=False)

sc.pp.neighbors(adata, use_rep="X_scVI")
sc.tl.umap(adata)
sc.pl.umap(adata, color="batch", ax=axes[1], title="After scVI", show=False)

sc.pp.neighbors(adata, use_rep="X_scANVI")
sc.tl.umap(adata)
sc.pl.umap(adata, color="batch", ax=axes[2], title="After scANVI", show=False)
```